**Two forms of a Claude Tag Google Cloud identity connection**

A Google Cloud identity connection in Claude Tag lets Claude call Google Cloud APIs by exchanging a short-lived identity token at a workload identity pool. The admin picks one of two forms when granting access. In the first, IAM roles go directly to the federated identity, and Claude acts as that identity. In the second, Claude acts as a dedicated service account that the admin creates. This choice decides what goes in the **Service account to act as (optional)** field of Claude's admin console: it stays empty for the first form and holds the service account's email for the second.